**The session event stream in the road trip planner is a tail**

The Managed Agent session event stream that the road trip planner quickstart (anthropics/claude-quickstarts) consumes is a tail, not a replay, and previews on it are never persisted. For that reason, every EventSource connect or reconnect re-fetches the event log through `/api/session` before trusting the tail. The quickstart's `CLAUDE.md` warns against "optimizing" that fetch away, calling it "the entire resume story."